**Timeline: the single-agent-loop-kit support desk example run and what followed**

Anthropic's `anthropics/single-agent-loop-kit` repository keeps records of real runs on its made-up Tamberwick Home support desk, under `examples/support-desk/example-run/`.

**2026-10-08.** Claude Code worked from the runbook prompt, without sight of `ANSWER-KEY.md` or `single_loop/`. The setting was `KIT_MODEL=claude-opus-5`, each variant got two reps, and no harness errors occurred. The example's synthetic production traces include a chain in which `account` is called and then `returns`, but the eval had no task for that chain, and the kit did not check for such gaps at that point.

**A day later.** A second run was made on seventeen tasks. It took a fresh baseline and tried the `diagnostics` subagent called as a tool. Its records are in `as-tool/`, which has a separate `README.md`.

**After the first run, dates not given.**

- Task t13 was added to cover the `account` then `returns` chain, together with six more tasks that watch for other breaks.
- The retailer's earlier name was swapped for Tamberwick Home everywhere, results, traces and diff included.
- The measured results and the findings based on them were removed from the write-up and from `plan/PLAN.md`. The renaming and this removal were the only edits to the records, and nothing was rerun.

**Now.** The kit checks chain coverage with `chain_coverage.py`. Its runner writes a `run.json` next to the results as well, and `compare.py` prints more. Of `fold-returns.diff`, the code change tested on 2026-10-08, the app part still applies to the current example, while the test hunk no longer does because `tests/test_kit.py` has moved on.